**Proving ownership of a container image for an MCP server**

Before the MCP Registry (in preview) accepts a Docker/OCI image as belonging to a server, the image itself has to carry that server's name, exactly as written in `server.json`. For a server whose `name` is `io.github.username/kubernetes-manager-mcp`, the author can add a Dockerfile label with that value. The key that the registry looks for is the annotation `io.modelcontextprotocol.server.name`:

```dockerfile
LABEL io.modelcontextprotocol.server.name="io.github.username/kubernetes-manager-mcp"
```